Someone who wants to author and manage Unbounce landing pages from Claude can find a plugin for that purpose in the Claude marketplace. It does this work through Unbounce MCP, and it bundles a connector to `mcp.unbounce.com` together with skills for page work. The plugin is named Unbounce Landing Page Builder, and its marketplace address is claude.com/marketplace/plugins/unbounce-landing-page-builder.